**`RawMessageDeltaEvent` and `MessageDeltaUsage` in the Ruby SDK's stream accumulator**

Every field of `RawMessageDeltaEvent` and `MessageDeltaUsage`, and of their `Beta` twins, is folded into the message that the Anthropic Ruby SDK accumulates from a stream. The reason is that the accumulated message has to equal the non-streaming `Message`, in both GA and beta. Both `resources/**/streaming_test.rb` suites test this. The repository's CLAUDE.md also notes a pitfall: an arm that names `Models::X` but not `Models::BetaX` silently does nothing on beta streams.